Laura Liibbe, senior director of product at the National Domestic Workers Alliance (NDWA), cautioned in a Q&A with Anthropic that scaling impact work with AI can look easy, "like you just use AI to solve the problem." Much harder, she said, is building a durable digital product that is embedded in an organization, connected to the rest of a human-centered ecosystem, and verifiably providing accurate and helpful information. She called it a deep process involving human capacity, subject matter expertise, trust, and real internal processes. NDWA built Ask Aya, a support tool for domestic workers, on Claude.